**Q: I keep staring at the `description` field for my Claude API tools and I'm not sure what belongs there. Just a short label? What does a good one look like?**

Look at the pattern in the Claude Cookbook customer service agent recipe (April 3, 2024), a Python chatbot with three client-side tools. Each description there covers two things: the action the tool performs and the output it gives back. For `get_customer_info` the text reads: "Retrieves customer information based on their customer ID. Returns the customer's name, email, and phone number."

`cancel_order` follows the same shape: "Cancels an order based on the provided order ID. Returns a confirmation message if the cancellation is successful." The recipe credits clear tool descriptions and schemas with enabling Claude to understand and use the available tools effectively.